**Does the organization change shape or only get smaller?**

Two different questions come up when a budget might fall. One is which lines lose money; the other is whether the mix among categories such as programs, operations and fundraising changes or stays in the same proportions. In a budget scenario chart drawn by Claude in chat, the first question is answered by switching the toggle to dollars, and the second by switching it to percentages.